You start Claude Code at the repository root, type `/`, and a skill from `apps/web/.claude/skills/` isn't listed. That is expected: a subdirectory's skills arrive only when Claude first reads or edits a file there (not with the sandbox enabled, nor before restarting after disabling it), and then they last for the session. Before that moment, typing the skill's name won't run it. On v2.1.257 or later you can skip the wait with `/add-dir`:

```text
/add-dir apps/web
```